**Was MCP's Spec Compliance group dropped because people thought it was a bad idea?**

The idea was not the problem. SEP-1302, created on 2025-08-05 to formalize Working Groups and Interest Groups in Model Context Protocol (MCP) governance, suggested retiring Spec Compliance while calling it a good idea that had gone stale. It added that it would be good for someone to spearhead a new Working Group, the group type that produces deliverables, on the subject. Two other Steering groups were marked for retirement in the same suggested migration path: Connection Lifetime and Streaming. Because the SEP is Final and kept as a historical record, it does not show what happened to these topics afterward.